A filesystem command sometimes carries a prefix: `LANG=C rm foo` sets an environment variable before `rm`, and `timeout 5 mkdir out` wraps `mkdir` in another process. From April 8, 2026, Claude Code 2.1.97 approved commands like these automatically when the prefix was a safe environment variable or process wrapper. The mode that received this behavior was Accept Edits mode.